The Lusha plugin for Claude reports buying signals, which are events at companies or among contacts that include funding rounds, hiring surges, headcount changes, job changes and leadership moves. Every signal is dated. Lusha's Claude marketplace listing gives the reason for the dates: they let users reach out at the right moment.